**I count more Descriptive controls on the Security posture page than entries rated `descriptive` in the Compliance API response. Is there a status I'm overlooking?**

Likely `attestation_not_enabled`. The page labels four statuses Descriptive, and only three of them carry the `descriptive` rating:

- `descriptive`: an information-only control that is reported, not rated. Its attestations are never shown.
- `not_applicable`: the control does not apply to the organization.
- `not_evaluated`: the setting, or another setting that decides whether the control applies, could not be read.
- `attestation_not_enabled`: a manual control that nobody can attest to. Its `rating` is `not_attested`.

To match the page's label, include the fourth status explicitly, for example in Python:

```python
shown_descriptive = (
    control["rating"] == "descriptive"
    or control["status"] == "attestation_not_enabled"
)
```

The response also leaves out some controls, so totals can still differ.